**Q: My Claude app returns screenshots, and I'm logging them as base64 right inside my eval trace JSON. Any reason not to?**

Yes, there are two. When you hill-climb a Claude-powered app (run a fixed eval, read the failures, change something, run again), the trace files that record each case's transcript get read every round. Raw base64 or binary blobs embedded in the trace text bloat the file, and they render as noise when someone views it. Write each image or binary payload to its own sidecar file, meaning a separate file stored outside the trace text, and put a markdown reference to that file in the trace. The transcript stays readable and the payload is still available.